**Our admin controls plugins and the Sales plugin hasn't shown up for me. I assume that means I can't do a pipeline review in Claude Cowork until it does?**

You can go ahead without it. The Sales plugin is optional for a pipeline review in Claude Cowork. It supplies ready-made skills such as `/pipeline-review`, but if your admin manages plugins and hasn't made it available yet, skip that step. Put your pipeline export, last week's review doc and your stage definitions in a working folder, point Cowork at it, and ask in plain language for scored opportunities, one-line reasons for the at-risk deals, and a manager-ready review doc. Afterward you can ask Cowork to save the work as a skill of your own.